A recruiting agency's tool takes a résumé and a job posting, then returns a fit summary. Recruiters like it until one of them, Aaliyah, tries to ask it for interview questions and finds only two upload fields. She reports it as a bug.

The behavior comes from the design. The tool is a workflow on the Claude API, meaning a predefined series of calls to Claude. Workflows are dedicated to specific types of tasks, which makes them far less flexible than agents, where Claude plans how to use a set of basic tools. The user experience is generally more constrained too, since the exact inputs to the flow must be known.

The developer can design a second workflow for interview questions, with its own defined inputs. If recruiters' requests prove too varied to predetermine, an agent fits, though its successful task completion rate is lower.